The tool runner in the Claude SDKs uses message threads by default, which creates a pitfall when the client also has client-side fallback. That beta middleware normally answers a refusal on the Messages API by resending the original request to the next model on your list. On a request that continues a thread, however, the retry fails. A fix exists, and it's covered under Message threads in the client-side fallback reference.